**How to record a supplier selection in Claude for Manufacturing**

The `supplier-quote-request` skill in the Claude for Manufacturing plugin produces a comparison of supplier bids and a recommendation. The choice itself belongs to the buyer. These steps follow the plugin's `approval-gates.md` file.

**Step 1: Wait for the comparison.** A selection is recorded only if you state it after the comparison was on screen.

**Step 2: Name a supplier on the comparison.** You may choose against the recommendation, and the file says such a decision is recorded without argument.

**Step 3: Give a name to record it under.** The selection needs a name from you. The file says an approval record never takes the name from the session account, an email address or git config.

**Step 4: Check the record.** Its shape is defined in `contracts/supplier-bid.md`, and it carries five things:

- who decided
- when the decision was made
- the bids on screen
- the suppliers who had not responded
- whether the choice followed the recommendation

**Step 5: Handle the follow-up yourself.** The record covers your decision and nothing beyond it. It does not act as a purchase order, and the ERP receives no write. It does not act as an award notice, and suppliers receive nothing until you send a drafted note.

**Step 6: Review any later bid.** A bid that is restated or arrives late, after your decision, is shown to you. The existing record is left unchanged unless you decide again.